`ConversationResetMessage` is a Python Agent SDK message type signaling that the conversation has been replaced while the connection stays open. The `/clear` command is one example of what causes the SDK to emit it. This message type requires Python Agent SDK 0.2.137 or later, and it is defined as a dataclass with three string fields.

```python
@dataclass
class ConversationResetMessage:
    new_conversation_id: str
    uuid: str
    session_id: str
```